Someone preparing a board deck may want a chart that moves, and a team onboarding new customers may want a short walkthrough of the product. A company all-hands might call for a quick explainer of a report. All three needs fit Claude Motion, the Claude feature that converts existing content into short animations. It is offered as a beta to organizations on the Team and Enterprise plans.